Choosing the period that a Claude API cost report covers takes one mandatory timestamp and one optional one, both in RFC 3339 format. On the legacy `GET /v1/organizations/cost_report` endpoint, the lower bound must always be sent: buckets beginning at or after it are returned, aligned to the start of the minute/hour/day in UTC. That bound is `starting_at`. An upper bound may be added with `ending_at`, which restricts the report to buckets ending before it.

```bash
curl -G https://api.anthropic.com/v1/organizations/cost_report \
    -H 'anthropic-version: 2026-10-21' \
    -H "Authorization: Bearer $ANTHROPIC_API_KEY" \
    -d 'starting_at=2025-08-01T00:00:00Z' \
    -d 'ending_at=2025-08-08T00:00:00Z'
```